**Q: I've run telephony inventories before, but never on Zoom. I take it numbers, ports, peering and SIP trunks can all be read under the one admin read scope?**

Yes. The Zoom plugin in Anthropic's knowledge-work-plugins repository has a Classic OAuth Scopes reference, and it places these APIs under `phone:read:admin`, described as "View all users' phone information". Number APIs include List phone numbers and Get a phone number, and porting is covered by List ported numbers and Get ported numbers details. The scope is also associated with List peering phone numbers, List carrier peering phone numbers, List BYOC SIP trunks and List SIP groups.